The marketing team at a furniture retailer reports something odd. They sign in through the browser without trouble, return to Claude Desktop, and the file tool still fails to connect. Their administrator, Dmitri, had registered an app with the vendor and pasted in its ID, so he assumed setup was finished.

He opens `main.log` in the logs directory on one device and finds an error from the token endpoint: `client_secret is missing`. For a managed MCP server, a successful browser step followed by a token endpoint error like this means the entry has a **Client ID** but the identity provider also requires the client's secret.

Dmitri keeps **OAuth** on **Bring your own client** and adds two things to the entry: the **Authorization server**, and the secret, which goes in **Client secret** or **Client secret helper script**.